**Say someone asks our Claude insurance bot for a lasagna recipe. Should it just answer to be friendly?**

In Anthropic's car insurance support example, it should not. That behavior falls under the task group called conversation management, which has two parts: staying on the topic of car insurance and redirecting off-topic questions to relevant subjects. When a customer asks something unrelated to insurance or cars, Claude clarifies that it does not discuss unrelated topics and then steers the user back to car insurance. For the lasagna request, that means no recipe, a brief explanation, and a return to insurance. Include this task when you prompt and evaluate Claude.